# Listening to Users of a Distributed Slash Command

A Claude Code slash command is a Markdown file with optional YAML frontmatter. Once it is distributed through a marketplace, unknown users run it, and its author needs ways to hear from them. The `marketplace-considerations.md` reference, part of the command-development skill in the plugin-dev plugin of the anthropics/claude-plugins-official repository, suggests several such channels.

The most direct one is a prompt placed after the command's results. Its template asks "How was your experience?" and offers four ratings: 👍 Helpful, 👎 Not helpful, 🐛 Found a bug and 💡 Have a suggestion. A user answers with one of the emoji or with `/command feedback`, a placeholder subcommand name.

Usage analytics complement direct replies. The reference names four things worth tracking for improvement: the most common arguments, failure rates, average execution time and user satisfaction scores. It says the tracking should preserve privacy, which it spells out as collecting no personally identifiable information, keeping aggregate statistics only and respecting a user's opt-out.

Beta releases invite feedback explicitly. The beta template labels the release in the frontmatter description, with v0.9.0 as its example version, and warns that features may change based on feedback. It states version, stability, support and feedback status, lists known limitations, and offers the placeholder subcommands `/command report-issue`, `/command suggest` and `/command join-beta`.

The pre-release checklist ties these ideas to shipping. Its Support category asks for a feedback mechanism, a complete README, a troubleshooting guide, a support contact and a specified license. Its Quality category asks that privacy be considered and security reviewed, that performance be acceptable, and that no TODO comments or debug code remain.